On a train with only his MacBook, a freelance iOS developer scrolls far up to check an earlier answer, then presses Control, Fn and the right arrow to get back to the newest message. Nothing moves, however often he tries.

His keyboard is working as expected. In Claude Code's fullscreen rendering, a research-preview mode that scrolls the conversation inside the app, the jump-to-bottom shortcut is `Ctrl+End`. A MacBook would type it as `Ctrl+Fn+→`, but that chord doesn't reach Claude Code on macOS, which leaves a MacBook keyboard with no working jump-to-bottom chord by default.

He has three alternatives. He can click the `Jump to bottom` button that floats over the transcript's bottom edge while he is scrolled up. He can scroll to the bottom with the mouse wheel, which resumes following new output. Or he can rebind the `scroll:bottom` action to a chord his keyboard can send.